**Our classifier refusals go to a queue that resubmits them to a different model. Can Anthropic's side handle that?**

*It works, but it's one more service to maintain.*

It can. Server-side fallback, in beta on the Claude API and on Claude Models on Google Cloud (Anthropic managed), has the API rerun a refused request on another model. Enable the `server-side-fallback-2026-07-01` beta, request a supported model such as `claude-opus-5-6`, and add this field to the request body:

```json
"fallbacks": "default"
```

With `"default"`, the refusal's category picks the model. Check two conditions before retiring your queue. The retry starts only when a safety classifier refuses, so any other failure still needs your own handling. It also happens only on requests that carry `fallbacks`, since the beta without the field does nothing. Batch processing doesn't accept the field.